**Laying out rules and a review in one prompt**

Priya builds the review feature for an online plant shop. Her first attempt pasted house rules and a customer's review into a single paragraph, and even she struggles to see where the rules stop and the review begins.

The Claude Cookbook recipe "Building a moderation filter with Claude" (published March 3, 2024) offers a prompt structure for the Claude API that gives each part its own place. It opens by casting Claude as a content moderation expert, lists a BLOCK CATEGORY and an ALLOW CATEGORY, and wraps the text to judge in `<user_text>` tags:

```
You are a content moderation expert tasked with categorizing user-generated text based on the following guidelines:
BLOCK CATEGORY:
- [Description or examples of content that should be blocked]
ALLOW CATEGORY:
- [Description or examples of content that is allowed]
Here is the user-generated text to categorize:
<user_text>{{USER_TEXT}}</user_text>
Based on the guidelines above, classify this text as either ALLOW or BLOCK. Return nothing else.
```

Priya fills the bracketed lines with the shop's rules and swaps `{{USER_TEXT}}` for each review. The recipe runs its Python version on `claude-haiku-5-5`.